A robotics startup splits its Claude bill between two product lines. One lead disputes a charge, saying that an engineer did gripper work inside the navigation team's claude.ai project. The developer who built the billing export is asked whether the platform would have caught that.

It would not. In Usage and Cost Analytics API reports, projects and project tags (labels such as `cost_code` placed on a project) are self-reported. People pick the project in which they work, and people pick the tags on that project. Claude does not verify that the work belongs to the project or to the tag.

The export shows where usage was recorded, so any review of whether it was filed correctly belongs to the startup's own process. Grouping by project and tag is in beta, for Claude Enterprise organizations with access to project tags.